**Q: Per-request conversation ID in OpenTelemetry traces, Anthropic Python SDK. Which `messages.create` argument is it?**

It goes on the client's `open_telemetry` option, under the key `conversation_id`. To set it for just one call, chain the call onto `client.with_options(...)`, which returns a copy of the client with the option you pass:

```python
message = client.with_options(
    open_telemetry={**client.open_telemetry, "conversation_id": "conv_42"}
).messages.create(
    model="claude-opus-5-6",
    max_tokens=1024,
    messages=[{"role": "user", "content": "Hello, Claude"}],
)
```

Keep the `**client.open_telemetry` part. `with_options()` replaces the whole `open_telemetry` option, so spreading the current value is what carries the client's other tracing settings into the copy.